**A teammate's notes list `/threads/{tid}/events/stream` as a Claude Managed Agents endpoint. Is that an older alias? It only gives me 404s.**

There is no such endpoint, so the notes need correcting. The `/events/stream` suffix belongs to the session level only, and a thread's stream has no `events` segment in its path:

```
GET /v1/sessions/{id}/events/stream           # session level
GET /v1/sessions/{sid}/threads/{tid}/stream   # one thread
```

Any wrong path on a stream URL comes back as a 404, and a wrong ID does too, so the status code alone won't tell you which mistake you made. Fix the path first, then confirm both IDs. If the 404 survives that, make sure the request carries the managed-agents beta header, since the thread endpoints are beta-gated and don't exist without it.